While reviewing a plugin's configuration file, a systems administrator finds a single entry, for a CAD program. She had been told the tool also reaches mail and the company's ERP, and she suspects something is missing.

The file is complete. Claude for Manufacturing, an Anthropic plugin, works with four connectors once they are connected: Microsoft 365, Oracle NetSuite, Infor M3 and Autodesk Fusion. Only Autodesk Fusion is declared in the plugin's `.mcp.json`. The other three are enabled in Claude itself, in its connector settings, and the plugin does not declare them.

For documents, mail and the export folder, she enables the Microsoft 365 connector in those settings. For ERP the plant connects either NetSuite or Infor M3 there. Fusion's address is already set by the plugin, but Fusion MCP Server still has to be enabled in the Fusion desktop app.